**Q: What actually happens when I customize an installed Claude Cowork plugin? Do I end up with a second copy?**

Claude adapts the plugin in place. Once the plugin (a package of skills built around a job) is installed, go to Customize → Plugins → [Plugin name] and click **Customize**. That opens a new Cowork task in which you and Claude tailor the plugin together. Give it a starter prompt: direct Claude to specific assets, share context about how your team works, or upload the examples you want it to use as a base. Claude then updates the plugin so that it reflects your team's context.